Name is a field in the Claude Console's Create key dialog that labels an Anthropic API key so the user can identify it later. In the Claude Academy course "Building with the Claude API", learners are told to enter 'Anthropic Course' as the name. Which fields the dialog shows depends on the user's organization and role.